**Q: What actually gets edited when the cowork-plugin-customizer skill tailors a plugin?**

Anthropic's cowork-plugin-customizer skill, from the knowledge-work-plugins repository, lists four types of changes:

1. **Placeholder replacements**, in generic setup of a template plugin, where `~~`-prefixed markers are swapped for real values: `~~Jira` → `Asana`, or `~~your-org-channel` → `#engineering`.
2. **Content updates**, which modify instructions, skills, workflows or references to match the organization.
3. **URL pattern updates**, such as `tickets.example.com/your-team/123` → `app.asana.com/0/PROJECT_ID/TASK_ID`.
4. **Configuration values**, such as workspace IDs, project names and team identifiers.

Claude makes these changes in Phase 3 of the skill's workflow, as it works through the todo list of customization items.